**Ranking the most active users**

A top-N ranking needs no explicit direction: when `order_by` names a metric, the results run in descending order by default, whereas the default `email_address` sort runs ascending. Sorting and grouping do not mix, since a request with `group_by[]` gets a 400 if it includes `order_by` or a direction on its own. In the Claude API's List User Activity endpoint (Claude Enterprise plan), the direction is set by `order`, which takes `asc` or `desc`. The request below leaves it out and returns the top ten:

```http
GET /v1/organizations/analytics/users?order_by=chat_metrics.message_count&limit=10
```